Request replay is the form a paid baseline run takes when a Claude API project has no eval. A representative sample of the project's real requests is sent again, and the four token counts (regular input, cache writes, cache reads and output) are priced at their own rates and totaled per task. The result is a measured baseline cost per task. Replaying spends real API money, so its expected cost is stated and the developer approves it first.